An incident can take away the very tools a team uses to respond. Preparation means setting up out-of-band communications and break-glass accounts, keeping runbooks and contact lists offline, retaining an incident response firm and outside counsel, and knowing the notification deadlines. Michael Moore of Anthropic gave this advice on December 18, 2026. For teams that use AI during response, he added two steps: check that the AI is approved for incident data, and apply for Defense Access in Anthropic's Cyber Verification Program.